Nadia leads a team whose tasks range from quick three-file checks to sweeping audits, and she wants to tell Claude Code roughly how many helpers to plan for instead of leaving it to chance.

Claude Code's workflow size guideline sets the number of agents Claude aims for when it writes a dynamic workflow, a script that orchestrates many subagents. It has four values:

| Value | Agent count Claude aims for |
| :- | :- |
| `small` | Fewer than 5 |
| `medium` | Fewer than 10 |
| `large` | Fewer than 50 |
| `unrestricted` | No guideline; Claude sizes the workflow to the task |

For quick checks Nadia picks `small`, and for audits `large` or `unrestricted`, using the Dynamic workflow size setting in `/config`. The value is advice rather than a cap, so a prompt that calls for another scale overrides it.